An organization owner in Claude for Government can look at request counts, input tokens and output tokens over a span as short as 24 hours or as long as 90 days. Estimated spend joins those figures when the Self-managed tiers view is selected, and it is absent from the Anthropic-managed tiers view. The chosen window applies to everything beneath the Usage divider on the Analytics page.